Two studios merge to build one game-localisation assistant that should retain each title's glossary between sessions. One studio reaches Claude through Microsoft Foundry, the other through Google Cloud, and neither wants to switch for a single capability.

Neither has to. The memory tool, which lets Claude keep files that persist across conversations, has stable status on the Claude API and on six further platforms:

- Amazon Bedrock
- Amazon Bedrock (bedrock-runtime)
- Claude Platform on AWS
- Claude Models on Google Cloud (Anthropic managed)
- Claude Models on Google Cloud (Google managed)
- Microsoft Foundry

Both Google Cloud variants are on the list, so the second studio is covered whichever one it uses. The tool needs a Claude 4 or later model. The glossary files live in the studios' application, because the tool is client-side and their handler executes every operation that Claude requests.